**Spot the mistakes: `Team_Docs: https://docs-mcp.example.corp/mcp`**

That line breaks the format rules for a Claude Enterprise MCP tunnel in several ways. Capital letters and the underscore aren't allowed in the name, which takes only lowercase letters, digits, and hyphens. The address lacks a port and includes a path, while the required shape is `scheme://host:port`. Keeping the `https://` scheme is possible, provided that the proxy settings supply `include_system_cas` or a mounted `ca_file`. A valid plain-HTTP version is `team-docs: http://docs-mcp.example.corp:8080`. Lines like this are called routes and go under `routes` in `config/mcp-proxy.yaml`.